**I'm new to this. I tried an SSH session from Claude Desktop to our Windows server, and it said the installer doesn't include the programs. Our Linux servers work fine. Did my install break?**

Your install isn't the problem. That message is the expected result with the offline installer for Claude Desktop on third-party (3P). An SSH remote session needs two programs on the host, the remote server and the Claude Code engine, and the offline installer includes neither one for Windows or macOS hosts. If your network blocks `downloads.claude.ai`, a session to such a host fails with the message you saw. Linux hosts work because the offline package carries both programs for them. On a network where that domain is blocked, connect to Linux hosts only.